# Dos and don'ts at the edges of client-side fallback

Client-side fallback is beta middleware in the Claude SDKs that resends a refused request to other models from a list. The rules below cover what it does for an application and where the application must still act.

**Do stream in the usual way.** In Python, open `client.beta.messages.stream` together with a `BetaFallbackState`, the per-conversation object that records which model took over:

```python
from anthropic import Anthropic, BetaFallbackState, BetaRefusalFallbackMiddleware

client = Anthropic(
    middleware=[BetaRefusalFallbackMiddleware([{"model": "claude-opus-4-8"}])],
)
state = BetaFallbackState()

with (
    state,
    client.beta.messages.stream(
        model="claude-opus-5-5",
        max_tokens=1024,
        messages=[{"role": "user", "content": "Describe a use-after-free bug."}],
    ) as stream,
):
    for text in stream.text_stream:
        print(text, end="", flush=True)
    response = stream.get_final_message()
```

**Don't open a new stream for the fallback model.** Its events arrive on the stream that is already open, added there by the middleware.

**Don't treat the end of a stream as proof of an answer.** Some refusals are not retried during streaming. Inspect the stop reason of the message that `stream.get_final_message()` returns.

**Do leave fallback credit to the middleware.** Fallback credit prevents a cached conversation from being billed as a second cache write on a retry, and the middleware redeems it automatically.

**Do write the retry yourself when no SDK is involved.** Code that calls the Claude API over HTTP, or that needs custom logic, implements its own retry and uses fallback credit in it.

**Don't plan on the middleware for Claude Managed Agents.** Only the Messages API offers client-side fallback, so a refused turn in Managed Agents needs handling of its own.